**MCP tunnels: access request and credential boundary**

MCP tunnels are a research preview on Claude Platform, so access has to be requested, using the form at https://claude.com/form/mcp-tunnels. The token and headers of the Tunnels REST API (a Workload Identity Federation bearer token, `anthropic-version` and `anthropic-beta`) are specific to Claude Platform. They do not carry over to a tunnel in Claude Enterprise, which has its own tunnel credentials.